Hana, a data analyst, wrote a Claude Code slash command that summarizes large exports. A colleague who tried it said the output worked but looked rough: ragged columns, long unbroken numbers, and no sign of whether it had finished.

For commands meant for distribution, the plugin-dev plugin's command-development skill lists "details that matter" in its marketplace-considerations reference, as part of professional polish. There are seven. Emoji and symbols are used consistently. Output columns are aligned neatly. Numbers are formatted with thousands separators. Color and formatting are used appropriately. Progress indicators are provided. The estimated time remaining is shown. Successful operations are confirmed.

Hana's colleague's complaints match several of these directly. Aligned columns fix the ragged table, thousands separators break up the long numbers, and progress indicators plus a final confirmation show when the run is underway and when it has succeeded.